The support check for `async_tools` on a Claude Managed Agents session create inspects more than one model. It starts with the agent's model as resolved after any overrides. It then covers the model of each predefined agent that the agent lists, whether or not the session ever starts that agent. If a checked model doesn't support async tools, which let an agent keep working while calls run, the create returns a 400 with the error code `async_tools_unsupported`.